An eval input for a Claude app is whatever one request into the tested flow carries. Often it is only a prompt string. It can also include attached files or images such as a PDF, user metadata or a profile, summarized memory of prior conversations, a conversation prefix, or a path to a docker image or workspace for an agent to run in. No schema is forced on it. Each case holds everything consumed by the entry point, the code that turns user input into the app's output.